While speaking a long bug description into VS Code, freelance web developer Marcus pauses to think, and the recording ends without him touching anything. He wants to know why it stopped and whether his words are lost.

Voice dictation in the Claude Code extension for VS Code stops by itself in two cases: after 15 seconds without recognized speech, or on reaching the 2-minute limit. Claude Code 2.1.307 added a notice on the microphone button for these automatic stops. The notice says why dictation ended, and it says that the text so far is kept.

On that version, Marcus looks at the microphone button to learn which limit he hit. A long pause points to the 15-second rule, and an unbroken monologue points to the 2-minute limit.